**`transport: "policy-only"`**

In Claude Desktop on 3P (third-party), `transport: "policy-only"` is the value an administrator uses in a `managedMcpServers` entry for a plugin-only MCP server. The entry carries the `toolPolicy`, which sets tool approval, and that policy covers a plugin's server with the entry's URL or name.

```json
{
  "name": "plugin-server-name",
  "transport": "policy-only",
  "toolPolicy": {
    "delete_*": "blocked"
  }
}
```